A contractor inherits a TypeScript project that lets Claude talk to a company's agents. He has edited a file and wants two things: a way to catch type errors, and the right way to launch the server for whichever client the staff use.

The Managed Agents MCP server (TypeScript) quickstart in anthropics/claude-quickstarts needs Bun and has three commands:

```
bun run stdio
bun run http
bun run typecheck
```

`bun run stdio` is for Claude Desktop and Claude Code, which connect over stdio through `src/server.ts`. `bun run http` is for claude.ai, which connects as a custom connector over Streamable HTTP through `src/server-http.ts`. `bun run typecheck` type-checks the project. The two entrypoints share one tool set, so the choice between the first two commands depends on the client being targeted.